**Q: Does Claude Duet get its own usage allowance, or does it draw on my plan?**

It draws on your plan. During the research preview, Claude Duet, Anthropic's proactive agent, shares your plan's usage limits with the rest of Claude. It also consumes them differently than a typical conversation does. The checks it runs in the background count toward the limits, so your messages are not the only thing that uses them. Larger tasks, such as building a financial model or a deck, require more model turns and more background work.